A public library's cataloging assistant logs only the name and time of each event it receives from Claude Managed Agents. When a librarian asks why a batch stalled, what one step consumed, or whether a long chat was condensed, the log has no answer.

The logger discards useful data, because some events carry metadata beyond the status change itself. Three fields are worth saving:

- `session.status_idle` has `stop_reason`, which explains why the session stopped and what type of further action the user must take.
- `span.model_request_end` has `model_usage`, the token counts used for cost tracking and efficiency analysis.
- `agent.thread_context_compacted` has `pre_compaction_tokens`, which shows how much was squeezed when the conversation history was summarized to fit context.

Storing those fields covers the librarian's three questions. The events can be streamed from `GET /v1/sessions/{id}/events/stream` or polled from `GET /v1/sessions/{id}/events`.